**Can Claude Platform workspaces map to teams or products?**

*Engineering, data science and support all want Claude API access, and finance wants to know who spent what. We also ship two products. I thought workspaces were only for dev versus prod?*

They aren't restricted to environments. Assigning workspaces to teams or departments gives you cost allocation and access control. For example, engineering gets developer access, data science has its own API keys, and support receives limited access for customer tools.

Organizing by project works too: a workspace for each of your two products tracks their usage and costs separately.

The team examples depend on workspace roles and API keys, which work differently on Claude Models on Google Cloud (Anthropic managed) and Claude Platform on AWS, so check those differences if you run there.